Hoping to save tokens, a freelance developer named Tomás cut a block of API-only instructions out of his CLAUDE.md and pasted it into a separate Claude Code rule. He is asking a colleague whether the move accomplished anything.

It did not, because he left the rule unscoped. In Claude Code, a rule holds a specific constraint or convention, and it can be limited to matching files with `paths:`. A rule without `paths:` is, in the words of Anthropic's June 18, 2026 article on steering Claude Code, "mechanically identical to putting the content in CLAUDE.md: always loaded, always costing tokens."

Rules are always-on unless they are path-scoped, so the saving comes from the scope. If his instructions concern only `src/api/**`, Tomás should add `paths:` for that pattern. The rule then loads only when matching files are touched.